**We already know fast mode from Claude Opus 4.6. When Claude Opus 4.7 got it, were the terms different?**

They were identical. Fast mode, a research preview, added support for Claude Opus 4.7 on May 12, 2026, with the same pricing, rate limits, and waitlist access as Claude Opus 4.6 fast mode. It offered significantly faster output token generation at premium pricing.

A request combined three things: the `fast-mode-2026-02-01` beta header and these two body fields.

```json
{
  "model": "claude-opus-4-7",
  "speed": "fast"
}
```

Fast mode for Claude Opus 4.6 was deprecated soon after, on May 28, 2026.